# Release walkthrough: Anthropic Python SDK 1.5.0, 1.6.0 and 1.7.0

Three releases of the Anthropic Python SDK appeared between 2026-09-10 and 2026-09-18, and several features were built up across them.

**1.5.0 (2026-09-10).** Tool objects became acceptable directly in `messages.create`, `parse`, `stream` and `count_tokens`. The client gained `Message.to_param()` and `BetaMessage.to_param()`, and the credentials code gained two errors, `CredentialsError` and `IdentityTokenFileError`. Managed Agents received auto mode tool permissions, and its sessions could mount public GitHub repositories with no `authorization_token`. User profiles received `external_user_details` and the `user-profiles-2026-09-04` beta value. That work followed 1.3.0 (2026-09-01), where beta user profiles lost `relationship` in favor of `access_type` and gained `external_user_onboarded_at`.

**1.6.0 (2026-09-15).** The client began supporting async credential token providers. Compaction support arrived in beta as a compaction parameter and signed compaction blocks. User profiles methods took a new `workspace_id` parameter.

**1.7.0 (2026-09-18).** The tool runner gained `compact_before_next_turn()`. Rate limits gained `group`, which carries a `display_name`, and `group_type` was deprecated. Workspace rate limits were extended again in 1.9.0 (2026-09-28) with `include_inherited` and `source`.

The split features need the most care when choosing a version:

- An app on 1.5.0 has the new credential errors, but async token provider support was not added until 1.6.0.
- An app on 1.6.0 has the beta compaction parameter, but the tool runner method `compact_before_next_turn()` needs 1.7.0.
- An app on 1.7.0 can read `group` on rate limits, but `include_inherited` and `source` need 1.9.0.